A freelance web developer adds a client's new staging server in Claude Desktop on her Mac. A dialog shows a fingerprint and asks whether she trusts the key. Her colleague, connecting to the same server, never saw that question.

This is how Claude Desktop treats a host key that isn't on record when the device's OpenSSH client makes the connection. Where the app can show a prompt, it displays the fingerprint and asks whether to trust the key. If she agrees, the app records the key in her `known_hosts` file. The question is skipped when the user's own SSH configuration accepts new keys without asking, which may explain her colleague's case. On macOS and Linux with Claude Desktop 4.16336.0 or later, the prompt depends on the `claude-ssh-askpass` helper; without it, `ssh` refuses the unknown host.